Token counting is offered on Claude Platform as an API for estimating token usage ahead of sending messages to Claude. The estimate helps keep requests within context window limits, where the context window is all the text a model can reference when responding, including the response itself. Staying inside matters because input that alone exceeds the window draws a 400 `invalid_request_error` ("prompt is too long") from the Claude API on every model.